**Anything to write down before I point our MCP tunnel chart at a new token Secret?**

*Helm, Claude Enterprise, self-stored connect token that leaked. I was about to overwrite the value and keep the old one as a fallback.*

Record the current value of `tunnel.connectTokenSecret` from your values before you change it. You need that name at the end, when you delete the old Secret.

Drop the fallback idea, though. The old Secret holds the leaked connect token, and whoever copied that token could take requests meant for your MCP servers. Don't set the old name in `tunnel.connectTokenSecret` again, and don't roll back to any revision that names it.